**Requiring one particular tool in a Claude API request**

When a request must produce a call to a specific tool, choose a model that accepts forced calls, such as Claude Haiku 5.5, and name the tool in the request. The Python SDK example below requires `get_weather`. The last argument does the forcing: `tool_choice` with the type `tool` and the tool's `name`.

```python
import anthropic

weather_tool = {
    "name": "get_weather",
    "description": "Get the current weather for a location.",
    "input_schema": {
        "type": "object",
        "properties": {"location": {"type": "string", "description": "The city name."}},
        "required": ["location"],
    },
}

response = anthropic.Anthropic().messages.create(
    model="claude-haiku-5-5",
    max_tokens=1024,
    tools=[weather_tool],
    messages=[{"role": "user", "content": "What's the weather in Paris?"}],
    tool_choice={"type": "tool", "name": "get_weather"},
)
```